**Does bringing our own storage on AWS mean indefinite retention?**

*We run Claude Platform on AWS with Enterprise Frontier Safeguards. Since we bring our own storage, I assumed the sealed prompts and responses have no time limit. Is that right?*

No, a time limit applies. On Claude Platform on AWS, the retention period for Sealed Safety Data is up to 28 days after you send the request. Sealed Safety Data is the Enterprise Frontier Safeguards (EFS) term for prompts, responses, and model reasoning encrypted in Anthropic's format, which automated safety monitoring uses and your team can't read. You do provide the storage, under your own access policies and audit logging, but the retention period for this category is still defined and counts from the request. EFS is in beta.